Following a merger, a ticket-resale company is moving its workloads from Microsoft Foundry to AWS. One service has Claude Haiku 5.5 label seat listings with no reasoning step, and the lead engineer wonders whether that behaviour survives the move or depends on a preview.

Turning off thinking, which makes Claude answer with no reasoning first, is a stable feature on every one of these platforms: the Claude API, Amazon Bedrock, Amazon Bedrock (bedrock-runtime), Claude Platform on AWS, Claude Models on Google Cloud (both Anthropic managed and Google managed) and Microsoft Foundry.

The per-model conditions are the same on each. Claude Haiku 5.5 and Claude Opus 5 take `disabled` as the `thinking.type`, and Claude Sonnet 5.5 takes `between_tools`, in each case at `high` effort or lower. The labelling service keeps `disabled` on the Messages API after the move. Managed Agents can't turn thinking off.